**Get Review Case on Claude Platform on AWS (beta)**

On Claude Platform on AWS, the beta Get Review Case endpoint, which reads one compliance review case (a record of messages that Anthropic flagged and sent to an organization to review), is reached at a regional `aws-external-anthropic` host:

```bash
curl https://aws-external-anthropic.$AWS_REGION.api.aws/v1/compliance/review/cases/$CASE_ID \
    -H 'anthropic-version: 2026-10-21' \
    --aws-sigv4 "aws:amz:$AWS_REGION:aws-external-anthropic" \
    --user "$AWS_ACCESS_KEY_ID:$AWS_SECRET_ACCESS_KEY" \
    -H "x-amz-security-token: $AWS_SESSION_TOKEN" \
    -H "anthropic-workspace-id: $ANTHROPIC_AWS_WORKSPACE_ID"
```

The command uses curl's `--aws-sigv4` option with AWS credentials, and it sends the session token and the workspace ID as headers.